A mobile phlebotomy service is writing an internal runbook entry titled "Can't turn on patient-data mode for Claude: who do we ask?" The mode is HIPAA readiness, which allows protected health information (PHI) on the Claude API under a Business Associate Agreement (BAA). For an organization admin, the right contact depends on the state of the **HIPAA compliance** card in the Claude Console:

- **Card visible, Enable button disabled:** contact Anthropic support (`support.claude.com`) or the account team.
- **Card hidden because the company confirmed the organization doesn't process PHI:** HIPAA readiness can't be turned on for this organization. Use a separate organization for PHI workloads.
- **Card missing for another reason:** contact the Anthropic sales team (`claude.com/contact-sales`). Anthropic executes the BAA and enables HIPAA readiness for the organization.

The runbook also notes that enablement is permanent and covers the entire organization.